# Four assumptions to drop when you read turn spans

Habits from strictly sequential systems can mislead anyone who inspects OpenTelemetry traces from a Claude Managed Agents session with async tools (beta, header `managed-agents-2026-04-01`). A span is a timed record in the trace, and a turn span is the span that stands for one stretch of the `running` status. The table pairs each assumption with the actual rule.

| Assumption | Actual rule |
| --- | --- |
| A turn span runs from the start of a turn to its end. | It covers a single period of `running`, which can be less than the whole turn. |
| Counting turn spans counts turns. | A turn that goes idle at `requires_action` has more than one turn span. |
| The span of a call sits beside the turn span. | For a call that the API runs, the span is a child of the turn span in which the call runs. |
| Calls and model requests take turns on the timeline. | The span of a call that the API runs can overlap model requests. |

The first three rules combine. Suppose a turn runs, goes idle at `requires_action`, and later runs again. The trace has a turn span for each period of `running`. A call that the API runs in the earlier period is nested under the earlier turn span, and a call that it runs in the later period is nested under the later one. Two calls from the same turn can therefore have different parents.

The fourth rule matters for arithmetic. If a model request lasts four seconds and a call's span lasts three, the elapsed time can be less than seven seconds, because the two may share part of the same interval.